**So if a state or local agency handles health information, Anthropic will sign a BAA? That's what I was told.**

That's correct for Enterprise and API customers. For most other government agencies, such as state and local agencies handling PHI (protected health information) or PII (personally identifiable information), Anthropic offers a HIPAA-ready configuration for Claude Enterprise and API customers. That offering includes the ability to sign a Business Associate Agreement (BAA). Anthropic publishes further details in "Business Associate Agreements (BAA) for Commercial Customers," "HIPAA-ready Enterprise plans" and its certifications overview, "What Certifications has Anthropic obtained?", which covers HIPAA, SOC 2, ISO 27001 and ISO 42001.